**Code Review: A Streaming Handler in the Claude API C# SDK**

The submitted change prints a reply as it streams and then fetches the complete message. Here `parameters` is a `MessageCreateParams`.

```csharp
var stream = client.Messages.CreateStreaming(parameters);
await foreach (RawMessageStreamEvent streamEvent in stream)
{
    if (streamEvent.TryPickContentBlockDelta(out var delta) &&
        delta.Delta.TryPickText(out var text))
    {
        Console.Write(text.Text);
    }
}
Message message = await stream.Aggregate(); // problem: second pass
```

**What is correct.** The condition inside the loop is the right way to print text on arrival. It picks out content block delta events, confirms that the delta carries text, and writes `text.Text` to the console.

**What must change.** The stream is read twice, first by `await foreach` and again by `.Aggregate()`. In this SDK each pass sends its own request, so `message` comes from a different request than the text the user saw. A caller has to choose one mechanism. Because this code handles events, the fitting one is `CollectAsync` with a `MessageContentAggregator`, which records events as they go by:

```csharp
var aggregator = new MessageContentAggregator();
await foreach (RawMessageStreamEvent streamEvent in client.Messages.CreateStreaming(parameters).CollectAsync(aggregator))
{
    if (streamEvent.TryPickContentBlockDelta(out var delta) &&
        delta.Delta.TryPickText(out var text))
    {
        Console.Write(text.Text);
    }
}
Message message = aggregator.Message();
```

**A fix to avoid.** Concatenating the deltas by hand would remove the extra request, but it duplicates work the SDK already does. The SDK produces the final `Message`, including content, tool inputs, stop reason and usage, and `aggregator.Message()` returns it once the loop has ended.